**Too little reasoning on one endpoint, too much on another**

Consider two Claude API endpoints. A planning endpoint returns answers with no thinking block, although its requests call for reasoning. A tagging endpoint ends with `stop_reason` `max_tokens` after thinking about simple inputs. One setting addresses both, in opposite directions: effort goes up for the planner and down for the tagger. The planner's code must still handle responses that lack a thinking block, as even the highest effort level doesn't ensure one.